The secretary of an investment club keeps the names that members are following on a sheet that changes every month. Companies come and go, and old lists need to be thrown out. He wonders whether Bigdata.com, which he found in the Claude marketplace, has anything for keeping such a list.

A saved set of names to follow is a watchlist, and Bigdata.com's listing includes five watchlist tools:

- `bigdata_create_watchlist`
- `bigdata_get_watchlist`
- `bigdata_edit_watchlist`
- `bigdata_delete_watchlist`
- `bigdata_watchlist_search`

The first four names carry the verbs create, get, edit and delete, which match his chores of starting a list, viewing it, revising it and discarding it. The fifth, `bigdata_watchlist_search`, follows a different pattern, with `watchlist` placed before `search`.